Customers who need HIPAA coverage, FERPA coverage, or customer-managed key coverage are told by Anthropic that they shouldn't link their Claude Platform organization to a product built on the Claude API. Linking is the step that lets such a product bill its usage to the customer's organization. The feature that this warning concerns is linked billing, which became available in beta on November 17, 2026.